`defaultModel` names the model that new chats, tasks and Code sessions start on in a third-party (3P) deployment of Claude Desktop, provided that `inferenceModels` isn't set. It arrived in Claude Desktop v20.24353.0, released on 2027-01-05. The setting can replace the models that users picked for themselves, once. An administrator must update all devices before adding `defaultModel` to a device profile.